**Do the C# picker names start with `Raw` like the event type does?**

*The type is called `RawMessageStreamEvent`, so I assumed its methods carry `Raw` or `Message` in their names too. I'm writing an event logger for Claude streams and want the spellings right.*

They carry neither. The Claude API C# SDK leaves the `Message`/`Raw` prefix out of the TryPick methods, the calls that check which kind of event a streamed item is. Your logger needs these six names:

- `TryPickStart`
- `TryPickDelta`
- `TryPickStop`
- `TryPickContentBlockStart`
- `TryPickContentBlockDelta`
- `TryPickContentBlockStop`

The content block methods keep `ContentBlock` in their names, and the other three have nothing between `TryPick` and the final word. In particular, `TryPickMessageStop` does not exist, so write `TryPickStop`. A typical call is `streamEvent.TryPickContentBlockDelta(out var delta)`.